Suppose a script in an agent's sandbox tries to redact a memory version or archive a memory store through the Claude API. It gets 403, and using the session organization's own key makes no difference. Attempts to create, update or delete memory stores or memories over the API end the same way. The cause is the memory store restriction on `limited` cloud sandboxes in Claude Managed Agents (beta), one of the errors marked "already fails" and therefore in force ahead of December 14, 2026.